**We route support tickets with Claude Haiku 4.5 and force a tool call every time. How does the fixed tool overhead change on Claude Haiku 5.5?**

It shrinks by 182 tokens per request in your setup. When a request provides at least one tool, the Claude API automatically adds a system prompt that enables tool use, and its size depends on the model and on `tool_choice`. With `tool_choice` set to `any` or `tool`, that prompt is 588 tokens on Claude Haiku 4.5 and 406 tokens on Claude Haiku 5.5. With `auto` or `none`, it is 496 tokens on Claude Haiku 4.5 and 286 on Claude Haiku 5.5. These counts exclude the `tools` parameter and any `tool_use` or `tool_result` blocks, which add their own tokens.